**Tracking when a scan project is shared or made private**

Sharing a Claude Code Security scan project with the organization leaves a record in the Compliance API, and so does making the project private. The record holds the project's `scan_project_id`, an `action` value (`"shared"`, `"unshared"` or `"unspecified"`), and optionally `access_via`, which describes the actor's authorization. In the results of `GET /v1/compliance/activities`, these records have the type `claude_code_security_scan_project_visibility_updated`, and their object is named `ClaudeCodeSecurityScanProjectVisibilityUpdated`.